A data engineer named Tomás leaves a Claude Code session running on his desktop and follows it from another device during a meeting. A notice appears saying that something `wasn’t run on your computer`. His first impulse is to paste the phrase into a search engine.

The answer is already on his screen. Tomás is in a Claude Code Remote Control session, in which the work runs on his desktop while he follows it from elsewhere. When a Remote Control message contains `wasn’t run on your computer`, or the plural form `weren’t run on your computer`, the message itself names the fix. Tomás should read the whole notice, including the text around that phrase, and then carry out the step it describes.